**Got `pause_turn` back from the Claude API. Should I tidy up the partial response, or write a "please continue" summary, before calling again?**

Leave the response alone. `pause_turn` is a stop reason that the Claude Messages API might return when a request uses server tools, web search being one example. To pick the conversation back up, make another request that includes the paused response exactly as you received it. Don't trim it, summarize it or rewrite it, since it has to go back as-is.

This is different from a `tool_use` stop reason, where your code runs a client tool and answers with a `tool_result` block. With `pause_turn`, passing the paused response back is the step that continues the conversation.